Priya builds an agent for a logistics firm with the TypeScript Agent SDK. Her MCP (Model Context Protocol) tool draws a route map, and she also wants to hand back the distance and stop count as clean data. So far she has been pasting stringified JSON into a text block.

The shape for a tool's reply is `CallToolResult`, the MCP tool result type from `@modelcontextprotocol/sdk/types.js`. Its `content` array is required, and each block's `type` is `"text"`, `"image"`, `"audio"`, `"resource"` or `"resource_link"`, with further fields that vary by type. The optional `structuredContent` is a JSON object that can travel alongside `content`, image blocks included, so the map goes in `content` and the numbers go in `structuredContent`. An optional boolean, `isError`, completes the type.

```typescript
type CallToolResult = {
  content: Array<{
    type: "text" | "image" | "audio" | "resource" | "resource_link";
    // Additional fields vary by type
  }>;
  structuredContent?: Record<string, unknown>;
  isError?: boolean;
};
```